**`OTEL_METRICS_EXPORTER=console` for debugging Claude Code metrics**

`OTEL_METRICS_EXPORTER=console` selects the console exporter for Claude Code's OpenTelemetry metrics, which suits debugging. Pair it with `CLAUDE_CODE_ENABLE_TELEMETRY=1` to turn telemetry on and with `OTEL_METRIC_EXPORT_INTERVAL=1000` to export every second. The interval is in milliseconds and defaults to 60000, and a reduced debugging value should be reset for production use. Set all three before running `claude`:

```bash
export CLAUDE_CODE_ENABLE_TELEMETRY=1
export OTEL_METRICS_EXPORTER=console
export OTEL_METRIC_EXPORT_INTERVAL=1000
```